The `poll_status` block of the `anthropic_federation_issuer` data source, in the Anthropic Terraform provider, holds three read-only attributes about JWKS (JSON Web Key Set) polling. `consecutive_failures` (Number) counts consecutive fetch failures since the last success. `last_fetched_at` (String) records when the last successful fetch completed. `next_poll_at` (String) says when the next fetch is scheduled and is null if polling is paused.

```hcl
output "consecutive_failures" {
  value = data.anthropic_federation_issuer.example.poll_status.consecutive_failures
}
```